# Decision guide: changing seats on a Claude Team plan

Each kind of seat change on a Claude Team plan affects the bill differently, and seat count also drives the team's monthly Claude API credits.

**A person is leaving and a replacement is arriving.** Remove the departing member and give the freed seat to the new one. Removal brings no immediate credit or refund on either monthly or annual billing. What you get is an open seat that can be assigned to someone else.

**The team is growing, or someone needs a Premium seat in place of a Standard seat.** Expect to pay on the day of the change. Adding members and upgrading seats both trigger an immediate charge, prorated to cover the rest of the current billing period.

**You hope a new seat will bring more API credits.** Team plans include monthly credits for the Claude API, and the credits from all seats go into one shared monthly balance. Two conditions matter for this decision:

- *Timing.* The balance is calculated from the plan's seats whenever credits are deposited. A seat you add is charged now, while the larger credit amount arrives with the next cycle.
- *The cap.* The shared balance tops out at $500 a month, however many seats the plan has.

As an illustration, three Standard seats plus two Premium seats yield $260 in API credits each month. One additional Premium seat lifts the next cycle's credits to $360. For a team already receiving $500, extra seats do not enlarge the balance.